"Try it in staging first, and roll back if anything breaks" is how a survey-software team handles every setting. A developer plans the same trial for the **HIPAA compliance** card in the Claude Console.

HIPAA readiness on Claude Platform on AWS can't be trialed that way. After it is enabled, the configuration is permanent, and an administrator can't disable it. It applies to the whole organization, so a staging workspace doesn't contain it. It also doesn't carry over from another Anthropic organization.

The reading has to come before the click. The developer should check the feature eligibility table against the features that the product uses and go through the list of what HIPAA readiness does not cover. The HIPAA Implementation Guide at https://trust.anthropic.com/resources gives the requirements, the covered features and the points to confirm with the Anthropic account representative.